`onExtractNoMatch` is a field on `mask` entries in Claude Code's `sandbox.credentials.envVars` setting. It decides the outcome when the entry's `extract` regular expression matches nothing in the variable's value. `"warn"`, the default, passes the variable through unmasked. `"deny"` removes it from the environment that sandboxed commands start with. `"error"` stops sandbox setup until the configuration is fixed. An entry that uses `decode` accepts only `"warn"` for this field.